**Export**, on the Usage page of Claude Console, downloads a CSV that breaks API usage down by API key and by model. The page is at platform.claude.com/spending/api-usage. Reviewing the file shows where an application still calls deprecated Claude models, which are functional but no longer recommended, and that helps in prioritizing updates to newer models ahead of the retirement date.